**Need a cheat sheet for the current Claude models: where is thinking always on, and what effort do they start at?**

Adaptive thinking lets the model decide how much to think, and the effort parameter steers it. It is always on for three current models: Claude Fable 5.2, Claude Opus 5.6, and Claude Sonnet 5.6. Claude Haiku 5.5 supports adaptive thinking as well, but it isn't marked as always on. As for effort defaults on the Claude API, Claude Fable 5.2 is the only one of the four that starts at `high`. Claude Opus 5.6, Claude Sonnet 5.6, and Claude Haiku 5.5 all start at `medium`.